**Strict tool use and protected health information**

Strict tool use in the Messages API compiles a tool's JSON Schema so that Claude's tool input matches it. As of October 2026, those compiled schemas don't receive the same protected health information (PHI) protections that prompts and responses receive. PHI therefore has to stay out of four parts of a strict tool's schema: property names, `enum` values, `const` values and `pattern` expressions.